**Our Google Cloud organization is tightly locked down, and it rejects the customer-owned storage Terraform. How do I tell what to change?**

Look at which resource was refused. The setup file for Enterprise Frontier Safeguards (beta) creates a Google Cloud Storage bucket, its key, and grants, and the fixes differ:

- A grant to an Anthropic account or to Cloud Storage was refused: allow those accounts, then apply again.
- An organization policy refused the key or the bucket: check your other policies, then apply again.

Once the apply succeeds, wait 10 minutes for the grants to take effect before clicking **Test setup** in the Claude Console or sending the Admin API activate request.